After some help from IT, Mei got Claude Code installed on her office machine, which reaches the internet through a corporate proxy that inspects TLS traffic. Now she wants the requests that Claude Code sends while she works to trust that proxy as well.

The environment variable `NODE_EXTRA_CA_CERTS` does this. Once Claude Code is installed, setting it to the corporate CA bundle, a PEM file with the proxy's certificate authority certificate, makes Claude Code's API requests trust that same bundle.

On macOS or Linux:

```bash
export NODE_EXTRA_CA_CERTS=/path/to/corporate-ca.pem
```

In Windows PowerShell:

```powershell
$env:NODE_EXTRA_CA_CERTS = 'C:\path\to\corporate-ca.pem'
```

Mei replaces the example path with the real location of the file. If she doesn't have the PEM file, her IT team is the place to ask.